**Troubleshooting: installing and signing in to Claude Code in the terminal**

**I want to install with npm. Should I add `sudo`?**
No. Running the npm install with `sudo` causes file-permission problems later. Use Node 18 or later and run the command without it:

```
npm install -g @anthropic-ai/claude-code
```

**Claude Code is installed, but I don't know how to authenticate.**
The right method depends on how your organization has provisioned access. When in doubt, ask your administrator or try `/login` first, since it is the default for most organizations. Pick one of the four cases below.

*Your organization uses a paid Claude plan.* This is the most common case. Run `claude`, then `/login`, and approve the request that appears in your browser. If an SSO prompt comes up, complete it as part of the approval.

*You were given an Anthropic Console API key.* Put the key in an environment variable before launching. The value below is a placeholder for your full key:

```
export ANTHROPIC_API_KEY=sk-ant-…
claude
```

*Access goes through Amazon Bedrock.* Run `export CLAUDE_CODE_USE_BEDROCK=1`, configure your AWS credentials, and then run `claude`.

*Access goes through Google Vertex AI.* Run `export CLAUDE_CODE_USE_VERTEX=1`, configure your GCP credentials, and then run `claude`.

**I set the Bedrock or Vertex variable. Is that all?**
The variable is only the first of three steps. Check that the matching cloud credentials are also configured, AWS for Bedrock and GCP for Vertex AI, before starting `claude`.